**A developer asks:** My understanding is that Anthropic only trusts the open-source SPIFFE server, so picking a paid vendor would lock us out of Claude API federation. True?

**Answer:** That's mistaken. SPIFFE is the CNCF standard for issuing identity to workloads, and SPIRE is its open-source reference implementation, one of several options. Commercial products issue SPIFFE-conformant identities too. Anthropic's Workload Identity Federation works with any SPIFFE implementation that emits OIDC-compatible JWT-SVIDs, which are SPIFFE identities in signed JWT form. When evaluating a vendor, confirm that it can issue such tokens and populate the `iss` and `iat` claims that Anthropic requires. The SPIFFE project site lists candidates under "Commercial software that implements SPIFFE".